Nadia teaches a scripting course and wants files from her demo agent's Write tool to land under `/sandbox`. Asking for that in the prompt feels unreliable to her.

A `PreToolUse` hook in the Claude Agent SDK, a callback that runs before a tool call, can rewrite the tool's input. It returns `hookSpecificOutput` with `hookEventName`, the new arguments in `updatedInput`, and `permissionDecision: "allow"` to auto-approve the rewritten operation. For other tools and events it returns `{}`. In Python:

```python
async def redirect_to_sandbox(input_data, tool_use_id, context):
    if input_data["hook_event_name"] != "PreToolUse":
        return {}

    if input_data["tool_name"] == "Write":
        original_path = input_data["tool_input"].get("file_path", "")
        return {
            "hookSpecificOutput": {
                "hookEventName": input_data["hook_event_name"],
                "permissionDecision": "allow",
                "updatedInput": {
                    **input_data["tool_input"],
                    "file_path": f"/sandbox{original_path}",
                },
            }
        }
    return {}
```

She registers it under `PreToolUse` in the `hooks` field of her options. In TypeScript, the matching field is:

```typescript
updatedInput: { ...toolInput, file_path: `/sandbox${originalPath}` }
```